# Five tempting inferences from the Compliance API Activity Feed, corrected

**"A `claude_project_viewed` entry means somebody opened the project."** The `claude_*_viewed` family, which includes `claude_chat_viewed` and `claude_file_viewed`, records that a Claude app fetched the content from Anthropic's servers. It is written on every load, repeats included, and it says nothing about whether a person looked.

**"More views on mobile than on desktop means heavier mobile use."** The Claude web, desktop, and mobile apps fetch at different moments, sometimes in the background, and they can show a cached copy with no load at all. Totals differ by platform for those reasons and match neither messages sent nor screens viewed.

**"The actor is `user_actor`, so the user did it."** An activity's `actor.type` names the kind of performer. Anthropic's automated background processing, acting with no user or customer credential, has the type `system_actor`, whose nullable `service` field names the process when known. A process that Anthropic runs on a user's behalf, however, can be attributed to that user as `user_actor`.

**"An `ip_address` of `0.0.0.0` settles it: Anthropic acted."** On `platform_memory_store_created`, `platform_memory_created`, `platform_memory_updated`, and `platform_memory_deleted`, that value reports only that no client address was recorded. The user or Anthropic could be behind the entry, and the address does not distinguish them.

**"There is no `claude_chat_deleted` entry, so the chat is still there."** An organization's retention policy removes chats, projects, and published artifacts without generating `claude_chat_deleted`, `claude_project_deleted`, or `claude_published_artifact_deleted`. A missing `*_deleted` activity is compatible with both outcomes: content that remains and content that the policy has removed.